Switching a Messages request from one current Claude model to another raises no question for a stored picture, but it calls for a check when the stored file is a PDF or a dataset. That difference comes from how the Files API treats file types: a `file_id` is usable on models that support the file's type. All current Claude models support images. For PDFs, and for other file types handled by the code execution tool, the documentation of each feature says which models qualify.